**How to install and start the browser-use-demo quickstart**

These steps bring up Anthropic's Browser Automation Demo with Claude, found in the `browser-use-demo` directory of the claude-quickstarts repository.

**1. Check the prerequisites.** You need Docker and Docker Compose installed on your system, and an Anthropic API key.

**2. Clone the repository and enter the demo's directory.**

```bash
git clone https://github.com/anthropics/claude-quickstarts.git
cd claude-quickstarts/browser-use-demo
```

**3. Configure the environment.** Copy the example file, then edit `.env` and add your `ANTHROPIC_API_KEY`.

```bash
cp .env.example .env
```

The demo sets its display resolution to 1920x1080, a 16:9 aspect ratio, for optimal coordinate accuracy. The `.env.example` file holds more options and the details of coordinate scaling.

**4. Start the demo with Docker Compose.** The standard command builds and runs it:

```bash
docker-compose up --build
```

While developing, add the `--watch` flag. It turns on file watching, which auto-syncs your changes:

```bash
docker-compose up --build --watch
```

**5. Open an interface.** Three are available once the demo is running:

| Interface | Address | Purpose |
|---|---|---|
| Main UI | http://localhost:8080 | The Streamlit interface |
| NoVNC browser view | http://localhost:6080 | Shows the browser |
| VNC | localhost:5900 | Accepts any VNC client |

Prompts for Claude go into the Streamlit interface on port 8080. The NoVNC address on port 6080 lets you see the automated browser, and port 5900 accepts a connection from a VNC client of your choice.